Narrowing the Claude Compliance API's list of local sessions to those that began within a time window means filtering on the first inference call. For the lower edge, an inclusive bound uses `gte` and an exclusive one uses `gt`. For the upper edge, `lte` is inclusive and `lt` is exclusive. All four belong to the `created_at` object among the query parameters of `GET /v1/compliance/apps/sessions/local`. Times are written in RFC 3339 format, and the UTC offset cannot be left off.